**Our org chart has managers who manage managers, and I planned to mirror that with agents in Claude Managed Agents (beta). If the middle-tier agents have workflows disabled, they should be safe to list on the top coordinator's roster, right?**

They won't be accepted. In a multiagent session the coordinator, meaning the agent the session runs on, is the only one that delegates, and delegation stops one level down. An agent with `multiagent` set in its own config can't go on a roster (the list of agents a coordinator may delegate to), and the create or update fails with a validation error. Disabling workflows on the middle-tier agent changes nothing, and neither does the `multiagent` type it uses. Flatten the design to one coordinator whose roster holds only agents with no `multiagent` field set.